# Shared accumulator fixtures in the Anthropic SDK for PHP

A streaming response from the Claude API arrives as a sequence of events, while the non-streaming endpoint returns one complete message. The code that bridges the two is called the streaming accumulator. It folds a stream of `message_*` and `content_block_*` events into the same message that the non-streaming endpoint returns.

The Anthropic SDK for PHP, kept in the GitHub repository anthropics/anthropic-sdk-php, stores table-test cases for this accumulator in its `fixtures/` directory. The cases are shared among SDKs. The file `fixtures/README.md` says of them: "These files are **byte-identical across every Anthropic SDK**."

## How a case is laid out

One case consists of two files that share a basename, written here as `<case>`. The pair sits in one of two directories, depending on which stream it covers:

```
ga/<case>.txt
ga/<case>.json
beta/<case>.txt
beta/<case>.json
```

The `ga/` directory is for the `/v1/messages` stream, and the `beta/` directory is for the beta stream.

## What a case checks

The `.txt` file supplies the input, a captured streaming response. The `.json` file supplies the expected result, which is the accumulated message written in non-streaming shape. A test accumulates a message from the stream and then compares it with the `.json` file. The assertion is that the expected message is a deep subset of the accumulated one, so the comparison starts from what the expected message contains and looks for a match in the message that the accumulator actually built.